Benchmarking AI-generated classroom materials calls for stated quality standards. To provide transparent, field-grounded standards for AI in K-12 education, a commitment the two organizations say they share, Anthropic and Learning Commons together wrote a set of evaluation rubrics. These rubrics measure the quality of materials produced by the K-12 teacher skills in Anthropic's repository and of comparable artifacts. They are found in the `evals` directory of anthropics/k12-teacher-skills on GitHub.